Google Cloud (Anthropic managed) exposes the beta Retrieve a Vault endpoint through the host `claude.googleapis.com`. The call fetches one Claude Managed Agents vault, a store of credentials for agents. Both the Google Cloud project and the workspace ID are written into the URL path, ahead of the `/invoke/v1/vaults/$VAULT_ID` part:

```
https://claude.googleapis.com/v1/projects/$ANTHROPIC_GOOGLE_CLOUD_PROJECT/locations/global/workspaces/$ANTHROPIC_GOOGLE_CLOUD_WORKSPACE_ID/invoke/v1/vaults/$VAULT_ID
```